**Q: I want to line up TypeScript Agent SDK turns with server-side timestamps. Does the result give a wall-clock time for the request, and why is it sometimes missing?**

The field you want is `request_sent_wall_ms` on `SDKResultMessage`, the final message with `type: "result"`. It is the epoch time in milliseconds at which Claude Code dispatched the API request, and it exists for joins against server-side timestamps.

It appears under narrow conditions. The result must be a success result (`subtype: "success"`), its turn must have sent an API request, and the field is present only together with `user_message_uuid`, the `uuid` of the message you sent that the turn answered. A result without `user_message_uuid` has no `request_sent_wall_ms` either.

```typescript
if (message.type === "result" && message.subtype === "success") {
  console.log(message.user_message_uuid, message.request_sent_wall_ms);
}
```